**Q: I've searched platform.claude.com for the reasoning behind how Claude Opus 5.5 was deployed and can't find the right document. What is it called?**

The document you want is the Claude Opus 5.5 system card, and its address is on anthropic.com rather than platform.claude.com: https://www.anthropic.com/claude-opus-5-5-system-card. It covers two things for this model, the safety evaluations and the deployment decisions.

Watch out for a similar name while searching. The Claude Opus 5.5 system prompt is a different item: it is the prompt that the model uses on claude.ai and in the Claude apps. For evaluation results and decisions about deployment, the system card is the one to open.